The MCP Progressive Disclosure Working Group houses experimental extensions in its repository, covering different approaches to organizing Model Context Protocol (MCP) primitives. Extensions SHOULD support at least Python and TypeScript implementations. They should also include two things: (1) end-to-end working demonstrations, and (2) detailed instructions for how others can integrate with them.